Two technical writers share a skill and disagree about which draft the latest one grew out of and whether it scored better. They want a record for each draft.

In the skill-creator plugin (anthropics/claude-plugins-official), `history.json` tracks version progression in Improve mode, and every entry in its `iterations` array records five things. `version` is an identifier such as v0 or v1. `parent` is the version it was derived from. `expectation_pass_rate` is the pass rate from grading, `grading_result` is the outcome, and `is_current_best` says whether this is the current best version. These are the first two entries in the schema's example, where the baseline v0 has a `parent` of `null`:

```json
[
  {
    "version": "v0",
    "parent": null,
    "expectation_pass_rate": 0.65,
    "grading_result": "baseline",
    "is_current_best": false
  },
  {
    "version": "v1",
    "parent": "v0",
    "expectation_pass_rate": 0.75,
    "grading_result": "won",
    "is_current_best": false
  }
]
```

Following `parent` settles lineage, and `expectation_pass_rate` settles the score.